**Does `@claude review always` work on fork PRs?**

*I maintain a repo with Claude Code Review. I subscribed a contributor's fork PR with `@claude review always`, expecting each of their pushes to be reviewed. They weren't. Did I mistype something?*

Probably not, because forks are an exception. `@claude review always` normally starts a review and subscribes the pull request to push-triggered reviews, but Claude Code Review's automatic reviews skip pull requests from forks. On a fork pull request, you have to comment `@claude review` for each review you want, even after commenting `@claude review always`. So after the contributor pushes, post a new top-level `@claude review` comment. Editing your earlier comment doesn't count, and you need write access to the base repository.